**Launch is tomorrow and our Claude API monthly spend cap looks too low. Who do I ask?**

For an urgent need like this one, contact Anthropic support at `support.claude.com`, since support can raise limits. The regular route is in the Claude Console: open the **Rate limits** page at `platform.claude.com/spending/rate-limits` and use **Request tier increase**. That one button handles both kinds of request, a higher monthly spend cap (the most your organization can spend on the API in a calendar month) and higher rate limits. If you use Claude Platform on AWS, the button on that page is named **Request higher limits** instead, and it has its own permission requirements.